**Making a Claude Tag Bundle usable across a Slack workspace**

Every channel in a Slack workspace, along with the workspace itself, can use a Claude Tag Bundle once that Bundle is attached to the workspace. The other kind of target for an attachment is a Slack channel. A Bundle is the Claude Tag object that carries instructions, Plugins, repositories, credentials and domains. Both kinds of attachment are made through one call:

```
POST /v1/organizations/claude_tag/bundles/{bundle_id}/targets
```

The name of this endpoint in Anthropic's beta Organization API is Attach Bundle.